Instructions copied from one team to another are causing confusion at a board-game publisher. The developers wrote steps for restricting their Claude Console organization to office networks, and the owner of the company's Claude Enterprise organization can't find the **Add entry** button in claude.ai.

Both teams are using IP allowlisting, the beta feature that limits access to listed IP ranges, but two controls carry different labels:

| Control | Claude Console | claude.ai |
|---|---|---|
| Add addresses | **Add entry** | **Add IP range** |
| Remote-access checkbox | **Allow admins to access this settings page from any IP address** | **Allow owners to access this settings page from any IP address** |

The other controls match. Each product has a toggle named **IP allowlist** and a **Save** button followed by a confirmation. The owner should click **Add IP range**.